Each month, the learning coordinator at an architecture practice asks Declan for the organization's sign-up records. Declan writes Go and would rather pull them with a scheduled job than collect them by hand.

For Academy enrollments, Anthropic's Go SDK provides `client.Organization.Academy.Enrollments.List`. It takes a context and an `anthropic.OrganizationAcademyEnrollmentListParams` query, calls GET /v1/organizations/academy/enrollments, and returns `*pagination.PageCursor[anthropic.AcademyEnrollment]` along with an error.

```go
// query is an anthropic.OrganizationAcademyEnrollmentListParams
page, err := client.Organization.Academy.Enrollments.List(ctx, query)
```

`List` is the only method on Academy enrollments. Declan's job can read the organization's enrollments this way, but `client.Organization.Academy.Enrollments` has no method for creating, updating or deleting one, and none for fetching a single enrollment by ID.